**My self-hosted Claude Managed Agents startup log has `(file)` after some lines and `***` on others. What am I looking at? Is `***` a sign that the value failed to load?**

It isn't a failure. The server logs `***` in place of a secret, so the real value stays out of that line.

Those lines are the server's startup report of its configuration. It logs the settings that you set and most of the defaults, and each entry says where its value came from. For example:

```text
server.addr=0.0.0.0:8400 (file)
```

This entry tells you that the listen address is `0.0.0.0:8400` and that the value came from the settings file. Because the log covers most defaults and not all of them, a setting that you never set may not appear.